**Printing only Claude's words in a C# console app**

*Hi! My request with the Anthropic C# SDK succeeds, but I want to show the user just the text of the answer. What's the pattern for that?*

Loop over the content blocks and pick out the text ones. Awaiting `client.Messages.Create(parameters)` gives you the complete response, and its `Content` property is a collection of blocks. Each block has a `TryPickText` method that returns true when the block is text and hands it to you through an `out` variable:

```csharp
var message = await client.Messages.Create(parameters);

foreach (var block in message.Content)
{
    if (block.TryPickText(out var textBlock))
    {
        Console.WriteLine(textBlock.Text);
    }
}
```

Here `client` is an `AnthropicClient` and `parameters` is a `MessageCreateParams`. The string you want is in `textBlock.Text`, and the `if` skips any block that isn't text.